# Worked example: tracing cache hits through a UI debugging session in Claude Code

A developer is fixing a layout bug and tracks which turns read from the prompt cache, meaning the API reuses the unchanged start (prefix) of the request.

**Early turns.** She shares several full-screen screenshots. Each is appended to the conversation, so earlier content is read from the cache.

**Changing permission mode.** She moves from Manual to accept edits. Switching between these two permission modes keeps the cache. Had she been using the `opusplan` model setting and entered or left plan mode, that move could have been a model switch, which triggers an uncached turn.

**A failed experiment.** A few turns on a new approach lead nowhere, so she runs `/rewind` to truncate the conversation to an earlier turn and restores file checkpoints too. The next request hits the earlier cache entry. That turn is older than the cache's time to live, but every later turn read through its prefix and kept it warm. The checkpoint restore has no separate cache effect.

**More screenshots.** One turn is slow. Her image count seems modest, but Claude Code caps the total size of images and PDFs in a request in addition to the API's limit on their number, and large screenshots reach that cap with fewer files. Claude Code dropped a batch of older images, which changed the messages containing them, so the request reprocessed the conversation from the earliest of those messages.

**Afterward.** Her next screenshot causes no slowdown, because the penalty comes once per removed batch. When she wants Claude to compare against her first screenshot, which was among those removed, she shares it again, since Claude can no longer see it.